**We ship Claude Code plugin marketplaces to a local folder on each machine. I assumed `"pathPattern": "/opt/approved/"` limits the allowlist to that folder. Right?**

Not as written. A `pathPattern` entry in the managed `strictKnownMarketplaces` allowlist is a regular expression, and it matches anywhere in the path, so an unanchored `/opt/approved/` also matches paths that merely contain that text further along. Begin the pattern with `^` to pin it to a directory prefix:

```json
{
  "strictKnownMarketplaces": [
    { "source": "pathPattern", "pathPattern": "^/opt/approved/" }
  ]
}
```

Claude Code tests the pattern against the `path` value of `file` and `directory` marketplace sources.